**Worked example: refreshing an internal wiki page about Claude Platform**

A TypeScript team keeps an onboarding page last edited in early September 2025. Here are five of its lines and their corrections.

**"Sign in at console.anthropic.com."** The Anthropic Console became the Claude Console at platform.claude.com in the September 16, 2025 move to the Claude brand. Both addresses served it until January 12, 2026, and the old one now redirects. The Help Center likewise became the Claude Help Center at support.claude.com. The wiki's setup instructions stay valid, since endpoints, headers, environment variables and SDKs did not change.

**"Docs are at docs.anthropic.com."** Link to platform.claude.com/docs, the documentation platform launched on November 19, 2025 alongside the Claude Console. The interim site, docs.claude.com, redirects there.

**"Write your own loop for tool calls."** The TypeScript SDK, like the Python SDK, gained tool helpers in beta on September 17, 2025. They add a tool runner for automated tool handling and type-safe validation of inputs.

**"Paste our report procedure into each prompt."** Agent Skills offer a way to package it. Launched on October 16, 2025 under the `skills-2025-10-02` beta, a Skill is a folder of instructions, scripts and resources that Claude loads dynamically. The procedure can be uploaded as a Custom Skill through the Skills API's `/v1/skills` endpoints, and Anthropic-managed Skills handle PowerPoint, Excel, Word and PDF files. The wiki should state that Skills need the code execution tool enabled.

**"Search results on Bedrock: check availability."** Replace this with a firm statement. Amazon Bedrock has supported search result content blocks with no beta header since November 21, 2025.